**I was told that hybrid search fixes ranking, so once I have vector plus BM25, the best chunk should always come first. Right?**

Not always. Hybrid search works well, but it can still put a less fitting chunk at the top. The Claude Academy course on Claude with Google Cloud's Vertex AI shows such a case. For the query "what did the eng team do with INC-2023-Q4-011?", you would expect the Software Engineering section to rank higher, since it specifically mentions both the engineering team and the incident. Hybrid search alone ranked the Cybersecurity section first. Re-ranking addresses this kind of miss: after the vector and BM25 results are merged, you send them to Claude and ask it to reorder them by relevance to the question.